**Restrict to roles with Claude Tag access** is the Enterprise plan setting that controls who can use Claude in Slack through Claude Tag. With it on, a member can invoke Claude only if their role grants the **Claude Tag in Slack** capability. An Owner sets it on the **Advanced** tab of the **Slack** page. Without a restriction, the default applies, and anyone in a connected Slack workspace can invoke Claude in channels.